**None of our sessions use memory stores yet**

*Our Claude Managed Agents drain loop for a self-hosted sandbox leaves out `work.secret`. Our sessions have no memory stores today. Can that line stay as it is?*

Add the secret now; it should always be passed through. The work item's `secret` is what lets the worker mount a session's memory stores. If the drain loop (the code that empties the work queue and hands items to the handler) omits it, any session with a memory store fails at claim time. The argument name varies by SDK:

- Python `handle_item`: `work_secret=work.secret`
- TypeScript `handleItem`: `workSecret: work.secret`
- Go `environments.HandleItemOptions`: `WorkSecret: item.Secret`

Treat the value as a per-session credential and keep it out of logs.